**Q: Using the Managed Agents MCP server quickstart in TypeScript, I sent a message, waited, and got a blank answer back. What happened to the agent's reply?**

The tool involved is `wait_for_idle`, which blocks until the managed agent finishes and then returns a `reply` and a `status`. In the anthropics/claude-quickstarts server (`managed-agents/mcp-server-typescript`), an empty `reply` has two explanations. The agent may have gone idle without emitting any text, for example in a turn made up only of tool calls. Or `status` is not `"idle"`, the one value that means the agent ended its turn.

Look at `status` first, then call `list_events`, which shows the full log of the session.